**What is a "memory" in a Claude API memory store, exactly?**

*I'm new to this and keep picturing some kind of opaque blob or database row. What am I actually storing?*

It is simpler than that. In the Claude API's beta memory stores, a memory is a text document that lives at a path inside a store, such as `/projects/foo/notes.md`. When you call Create a Memory (`POST /v1/memory_stores/{memory_store_id}/memories`), the API returns it as a `BetaManagedAgentsMemory` object whose `type` field is `"memory"`.

That object carries an `id` (`mem_...`), the `path`, the `memory_store_id` (`memstore_...`) of the store it belongs to, a `memory_version_id`, the `created_at` and `updated_at` timestamps, `content_size_bytes`, `content_sha256`, and the UTF-8 text in `content`. The `content` field is `null` when the response uses `view=basic`.